Creating a tunnel ahead of time is optional when Claude Platform MCP tunnels (research preview) are deployed through Helm with programmatic access. If `values.yaml` names no tunnel, the setup hook makes one while the chart installs. An operator who prefers a tunnel already made in the Claude Console supplies its ID instead:

```yaml
tunnel:
  id: "tnl_..."
```

The setting that switches between the two behaviors is `tunnel.id`, and leaving it as `""` triggers creation.